Kwame maintains an add-on that his hospital supply company already publishes to its staff. He has fixed a typo in its files, wants to ship the correction, and wonders whether staff will receive it.

Create Plugin Version in the Claude API adds a version to an organization-owned Plugin by uploading the new version's files:

```
POST /v1/organizations/plugins/{plugin_id}/versions
```

The new version becomes the one served to members, with one condition: the Plugin's served version must not have been pinned. Pinning happens when Update Plugin (`POST /v1/organizations/plugins/{plugin_id}`) is used to choose the served version, for example in a rollback. If nobody has pinned Kwame's Plugin, his upload is what members get. If someone has, the upload is stored and members continue to be served the pinned version.